Four layers of history accompany each figure, table, report, or notebook made in Anthropic's Claude Science app. A scientist tracing one of these first-class objects will find a snapshot of all packages and versions used, the conversation itself with the reasoning behind the result, the exact code that reproduces it, and a description of the work written for humans to read. Anthropic calls this design choice full provenance on every artifact.